Benedict, a marketing analyst, has a year of campaign data in a single 80 MB export and wants Claude to summarize it in his Cowork project, the place where he keeps his folders and standing instructions for this work.

The file is over the limit. In a Cowork project, Claude reads individual files up to 50 MB. The limit is stated per file, so Benedict checks the size of each file he wants Claude to read.

He can export the data again in smaller pieces, such as one file per quarter, each no larger than 50 MB. When he drags those files into the project, they are copied into its first folder.